`NODE_EXTRA_CA_CERTS` is the setting to use when Claude Code's `/ship` command reports `because it doesn't trust the server's certificate` for a self-hosted GitLab or Bitbucket server. That message can appear, for example, when your company's own certificate authority (CA) signed the server's certificate, and it's a sign that Claude Code can't use the server's web API yet. Set `NODE_EXTRA_CA_CERTS` to that CA's file, then restart Claude Code.